**Stopping servers and watching verification in Claude Desktop**

To shut down every dev server in one step, or to start or stop servers, in Claude Desktop's Code tab, use the **Dev servers** menu in the header of the Browser pane (SSH sessions don't have this menu). That same pane is where the running app can be used by hand and where Claude's self-checks are visible: screenshots, DOM inspection, clicks, form filling, and fixes. If a local session's server is up but no pane appears, find the server's card in the chat and select **Open**.